The formative check and flexible-grouping language are two of the elements that Anthropic's `k12-lesson-differentiation` skill requires in science lessons. The formative check is a concrete mid-lesson or end-of-lesson prompt, either an exit ticket or a CER (claim, evidence, reasoning) check, placed inline in the phase where it occurs; "circulate and observe" does not qualify. Flexible-grouping language ties tier assignments to the evidence from this particular lesson, keeps them revisable during the lesson based on the formative check, and appears as a compact callout box in the lesson header.